# Finding Zoom Meetings Through MCP: The Search and Act Guide

Anthropic's knowledge-work-plugins repository on GitHub contains a partner-built Zoom plugin, a Claude plugin for planning, building and debugging Zoom integrations. The plugin bundles Zoom MCP connectors, defined in `.mcp.json`, and its zoom-mcp skill includes a guide called "Search and Act". The guide gives patterns for finding meetings and taking action using the current Zoom MCP tool surface, meaning the set of tools that the Zoom MCP server presently exposes.

The starting point of the guide is `search_meetings`, a tool that looks for meetings by topic or time range. It is meant for cases where the user begins from what was discussed rather than from a known meeting ID:

```text
search_meetings
  q: "budget review"
  from: "2026-03-01"
  to: "2026-03-06"
  page_size: 10
```

Here `q` holds the search text, and `from` and `to` give the dates of the range.

After a meeting has been found, the usual next call is `get_meeting_assets`, with `meetingId` set to the meeting's ID or UUID. The skill names this two-step sequence "Search Then Inspect Assets" and describes it as the main MCP pattern for retrieving summaries, recording references, linked docs and other meeting-related assets.

The guide also sets a boundary. Some requests are deterministic operations: creating a meeting, rescheduling one, updating its settings or deleting it. For these, Claude is told to route to the plugin's rest-api skill (`rest-api/SKILL.md`) instead of assuming that the current Zoom MCP surface exposes meeting CRUD, the create, read, update and delete operations on meetings.